**Okay, so I've got a domain ID from one of our Claude Tag bundles. I'd like to look it up, maybe tweak it, maybe get rid of it. What do those calls look like in Python?**

All three are beta methods in the Anthropic Python SDK, and they share the path /v1/organizations/claude_tag/bundles/{bundle_id}/domains/{domain_id}. You need the bundle's ID as well as the domain's.

```python
domains = client.beta.organization.claude_tag.bundles.domains

domains.retrieve(domain_id, bundle_id=bundle_id)          # GET
domains.update(domain_id, bundle_id=bundle_id, **params)  # POST
domains.delete(domain_id, bundle_id=bundle_id)            # DELETE
```

Looking the domain up and changing it both produce a `BetaClaudeTagBundleDomain`. Deleting it produces a separate type, `BetaClaudeTagDeletedBundleDomain`.